An SDK contributor named Tomasz has agreed to help lead a Model Context Protocol (MCP) Working Group, the kind of group that produces SEPs, implementations and code. His list of responsibilities so far reads "improve the protocol," which tells nobody what the group owns.

SEP-2149, the Final process proposal created 2025-01-15 that defines MCP's charter template, spells out what a Working Group's In Scope list covers. Tomasz should enumerate four kinds of responsibility:

1. Specification work: the specific spec sections or SEPs the group owns.
2. Reference implementations: SDK components or reference implementations.
3. Cross-cutting concerns: areas that require coordination with other groups.
4. Documentation: the group's documentation responsibilities.

This list applies to Working Groups; Interest Groups describe their scope differently. Because SEP-2149 records the design as accepted, later changes appear in the current MCP specification and its changelog.